**Weird bug: after I set a fixed domain on my MCP App resource, opening the widget in one Claude chat disables the widget in a different chat. Why?**

The fixed `_meta.ui.domain` can widen the iframe origin. With it set, the origin can be shared across conversations and tabs for your connector, and `BroadcastChannel` reaches anything on the same origin. Where the origin is shared, a fixed channel name such as `"my-app-cart-supersede"` puts widgets from separate conversations into one supersession election, the comparison in which older copies disable themselves. A widget in one conversation can then supersede a widget in another.

Without `ui.domain`, Claude derives the origin from the conversation and connector. To keep the fixed domain, append a server-generated scope key to the channel name.